A screen share at an interior design studio briefly exposed a secret for the trial-era link between Claude and the studio's supplier database. The founder hopes to swap one credential and carry on.

The link is a research preview MCP tunnel in claude.ai whose banner says "This is a beta tunnel." For such a tunnel, access is cut off after any leak by these steps, which an Owner (Owner or Primary Owner) takes in order:

1. On the **Tunnels** page, revoke each active Tunnels API key with **Manage keys** under **Tunnels API**.
2. In **Organization settings > Connectors**, remove each custom connector that points at the tunnel domain.
3. Archive the tunnel.

Archiving is permanent, so the studio will not get this tunnel back. The remaining step is to contact its Anthropic account team.